The expiry set through `expiresInSeconds` is fixed once a Claude Files API upload is made. It cannot be changed afterward, so the `$client->files->upload()` call in the Anthropic PHP SDK (0.43.0 or later, no beta header) is where the value gets decided. A file uploaded as below keeps its seven-day expiry, and messages that reference it after that point fail:

```php
use Anthropic\Core\FileParam;

$file = $client->files->upload(
    file: FileParam::fromString($content, 'report.txt', contentType: 'text/plain'),
    expiresInSeconds: 604800,
);
```

Allowed values are whole numbers from 3,600 to 7,776,000 seconds.